Step three of fallback credit recovery resends the original request to the fallback Claude model without `fallback_credit_token`. It follows two retries that carry the refusal's token: a continuation of the partial response and a resend of the original request. Dropping the token gives up the credit, so this call is billed at the normal price and not at the credit's cache read prices. It is skipped when server tools have run, since it would run them again. Fallback credit is a Claude Platform beta (header `fallback-credit-2026-07-01`).